**Where the Claude Tag Skills view is located**

The Skills view of Claude Tag analytics can be reached in two ways. It is found in Analytics, and it can also be opened through the Usage links in admin settings. Anthropic announced this beta view on October 26, 2026, to show how often Claude runs each skill attached in an organization's Slack channels and which skills go unused.